To pick a model for a kitchen renovation estimator, a developer writes a Go script that sends the same floor plan descriptions to Claude Opus 5 and Claude Opus 5.6, changing only the model ID. The comparison has a hidden second variable.

Effort is the Claude API parameter for cost-quality control, and it sets thinking depth. When a request leaves it out, the default depends on the model. Claude Opus 5 defaults to `high`. Claude Opus 5.6, Claude Sonnet 5.6 and Claude Opus 5.5 default to `medium`. The script is therefore running Opus 5 at `high` against Opus 5.6 at `medium`.

For a test at matching levels, both requests state the effort explicitly. In the Anthropic Go SDK that means setting `Effort` under `OutputConfig` to the same level, such as `high`, in each request.